An events coordinator at a trade association asks whether her team's software can capture everything from their Zoom webinars: speakers, audience, rehearsal and audience questions. The Zoom plugin's RTMS webhooks reference, in Anthropic's knowledge-work-plugins repository, answers each part separately, and most answers come with a limit.

Panelists are covered, since full audio and video streams are available for them over RTMS. Attendees are view-only participants, and their individual streams may not be available. Practice sessions are not documented for RTMS, so the reference says nothing either way about capturing a rehearsal. Q&A and polls are not exposed via RTMS at all. Her developer can plan on panelist audio and video, treat attendee streams as uncertain, and leave questions and poll results out of the RTMS design.